A team comparing Claude Opus 4.1 with the Claude 4 models reads two documents of different scope. Detailed documentation for Opus 4.1 stands apart at https://www.anthropic.com/claude-opus-4-1-system-card, under the name Claude Opus 4.1 System Card. The Claude 4 models, by contrast, are described collectively at https://www.anthropic.com/claude-4-system-card, and that group document is called the Claude 4 System Card.